**Token counting returned a thinking-signature 400. Is that a glitch?**

*I only called `count_tokens` on a trimmed Claude Mythos 5.2 conversation, no generation at all, and got "The block is bound to a different conversation". I've resent it five times with backoff.*

It isn't a glitch. The Claude API's `count_tokens` can return the same history-editing 400 as a normal request, so a conversation whose system prompt, tool list or earlier messages changed after a thinking block was produced can fail there too.

Backoff won't help, because an identical body never clears this error however often you send it. The request itself has to change: either remove the affected thinking blocks, or resend with `thinking.block_binding.prefix_mismatch_behavior: "drop_block"` under the beta `thinking-binding-controls-2026-08-01`. Then stop trimming history in place.